**Q: I started Claude Code inside `packages/api/`, and now I need a change in `packages/shared/` too. Do I have to run everything from the repo root instead?**

No. A session started from a subdirectory can access only that subtree until you grant more, and Claude Code has two ways to grant it: the `--add-dir` flag and the `additionalDirectories` setting. Either one lets Claude read and edit a sibling package such as `packages/shared/` from the same session. They also work for an entirely different repository.

Starting from the repository root remains the better fit when your tasks span multiple packages or subsystems, since it gives Claude access to every file.